**Worked example: one drafted Claude prompt and the step that follows**

Nadia is building a recipe assistant on the Claude API. She has drafted a prompt that asks Claude to turn a user's message into a shopping list, and she has to decide what comes next.

Three paths are typically open at this point. She can test the prompt once and call it good enough. She can test it a few times and tweak it to handle a corner case or two. Or she can run it through an evaluation pipeline, which is automated testing that scores the prompt, and then iterate based on objective metrics.

Her first trial uses a tidy message naming one dish, and the list looks right. Nadia does not treat that as proof. Deployed prompts get used in ways their authors never anticipated, and one that seems solid in limited testing can quickly break down against the full variety of real-world inputs. Her users will not all write tidy messages about a single dish.

She takes the third path and uses prompt evaluation in three ways:

1. **Expected answers.** She tests Claude's shopping lists against the answers she expects.
2. **Error review.** She reviews the outputs for errors and revises the prompt where they appear.
3. **Version comparison.** She compares the revised prompt with the original version of the same prompt.

This path asks more of Nadia at the start, because a pipeline requires upfront investment in time and testing infrastructure. The return comes in the reliability and robustness of the final application. Her aim matches the goal of the approach: problems with the shopping-list prompt should be caught during development rather than after her users encounter them.